One conversation can hold both a thorough multiagent turn and a lightweight follow-up. Claude's Python orchestration mode example shows this at the end of its file: it creates a single agent, gives it the main task while default subagent fan-out is active, disables that behavior, and then asks the same agent for a brief recap.

```python
agent = ModeAgent(MODEL)
print(agent.turn(task))
agent.set_mode(False)
print(agent.turn("Briefly summarize what you found above, no fan-out needed."))
```

After the switch, the orchestration tool returns to per-request opt-in. The change is signaled through mid-conversation system messages, on models and platforms that support them, and the call that triggers it is `ModeAgent.set_mode`.